A private tutor hands his calculus students scans of his own handwritten summary sheets. A parent has remarked that they look rough next to the school's textbook. He wonders whether an AI tool would give him only a bare transcription that he would then have to lay out himself.

Claude goes further than transcription. From handwritten math notes, it generates a complete document in LaTeX, a typesetting system for mathematical text, that is ready to print as a PDF. The result has professional formatting, colored boxes, formulas and typography ready for students. To get it, he uploads photos of the sheets to a Claude chat and asks for a professional-looking LaTeX document that resembles a published textbook page, with colored boxes and precise equations, converted to PDF.